**A 400 error after changing earlier content mid-conversation with Claude**

A Claude Messages API request can fail with a 400 error when it both modifies content from earlier in the prompt and passes thinking blocks back. An application that revises a cached document block partway through a chat is one case where earlier content gets edited. The way around the error is to leave prior content as it was and deliver the update in a new message. This behavior applies to Claude models with preserved thinking.